`organization_role` is the body parameter of the Claude API's Update Service Account endpoint that sets a service account's org-level role. Setting it to `admin` may require an interactive credential, which means a user OAuth token or a Console session:

```json
{ "organization_role": "admin" }
```

The condition applies even when the account already has the `admin` role and the request would leave it unchanged. To avoid touching the role, omit the parameter or send `null`.